A developer building a study assistant in Python has picked an experimental Claude API feature from the documentation and has its name in hand. He wants a minimal request that turns it on before he wires it into the product.

The feature is the context editing beta, named `context-management-2025-06-27`. In the Claude Python SDK, he calls `client.beta.messages.create` and lists that name in `betas`. This request uses the model `claude-opus-5-6`:

```python
client = Anthropic()

response = client.beta.messages.create(
    model="claude-opus-5-6",
    max_tokens=1024,
    messages=[{"role": "user", "content": "Quiz me on photosynthesis"}],
    betas=["context-management-2025-06-27"],
)

print(response.content)
```

The call goes through `client.beta`, the namespace for requests with beta features enabled. The SDK sends the `anthropic-beta` header for him, so he writes no header code. As with any beta, context editing is experimental.